**Where the API key should live**

Noor is a freelance developer connecting a client's scheduling API to Claude. The API needs a key, and to get moving she pasted it near the top of `server.py`. She also appended it to a request URL and logged that URL while debugging. Now she is about to commit the file.

All three spots are unsafe for an MCP server, the program that gives Claude tools and calls the API on its behalf. A key in committed code, in a URL or in a log can leak. When the API behind an MCP server needs a key, the key belongs in an environment variable, a value set outside the code, that the server reads. Before committing, Noor removes the key from the file, the URL and the log line, and has the server read it from the environment.